**Release manager rotation and transition in SEP-3398**

SEP-3398 (Release Cycle Updates), accepted on 2026-10-14 for the Model Context Protocol (MCP), has a primary and a secondary release manager coordinate each cycle, with the secondary becoming primary for the following release. Serving as secondary prepares a manager to lead, and naming responsibility for each overlapping cycle avoids an ambiguous handoff. The proposal also proposes moving the December 2026 release target to late March 2027, creating time to introduce the calendar and readiness milestones while crediting planning already performed.